**Q: My own texts get through to Claude Code over the iMessage channel, but when my coworker tries, nothing happens. How do I let her in?**

By default the iMessage channel, a research preview plugin for macOS that pushes texts into your running Claude Code session, passes through only your own messages. To admit another contact, add her handle at the Claude Code prompt:

```
/imessage:access allow +15551234567
```

A handle is either a phone number in `+country` format, as above, or an Apple ID email like `user@example.com`.

Choose contacts carefully. The sender allowlist also gates permission relay, the forwarding of Claude Code permission prompts, if a channel declares that capability. In that case anyone who can reply through the channel can approve or deny tool use in your session.